**Asana plugin for Claude Code**

The Asana plugin is a project management integration listed in the Claude plugin marketplace. It connects Claude Code to Asana's V2 MCP (Model Context Protocol) server at this address:

```
https://mcp.asana.com/v2/mcp
```

Through that connection, a Claude Code user can create and manage Asana tasks, search projects, update assignments and track progress.